Before a release, a quality assurance lead on a mobile app team writes out his chores. He has to check that the service's endpoints behave, give the front-end developers a stand-in for a service that is unfinished, get reference pages out, and look for weaknesses. He asks whether a single add-on for Claude Code covers the list.

According to its listing in the Claude plugin marketplace, the Postman plugin does. The listing names seven tasks: sync collections, generate client code, discover APIs, run tests, create mocks, publish docs, and audit security. His endpoint checks fall under running tests, and the stand-in is a mock. The reference pages match publishing docs, and the search for weaknesses matches the security audit.

The listing groups all seven under "Full API lifecycle management for Claude Code" and states that the plugin is powered by the Postman MCP Server.